**Finding real-time locations and emergency service users in Zoom Phone**

Real-time location in Zoom Phone can be listed for IP phones or for users, through two separate GET requests:

```
GET /phone/metrics/emergency_services/realtime_location/devices
GET /phone/metrics/emergency_services/realtime_location/users
```

The first is `listPhoneRealtimelocation` and the second is `listUserRealtimeLocation`. Four more user lists share the prefix: `default_emergency_address/users`, `detectable_personal_location/users`, `location_sharing_permission/users` and `nomadic_emergency_services/users`. That brings the total to six emergency services endpoints, all part of the Dashboard tag in the Zoom Phone API.